# Choosing a claim mode for cma-dispatcher

`cma-dispatcher` provisions a Kubernetes Agent Sandbox pod for each Claude Managed Agents session. Its `-claim-mode` flag (`CMA_DISPATCHER_CLAIM_MODE`) takes `sandbox_claim` or `direct`. Three questions settle the choice.

**Does the cluster ban projected tokens in a sandbox pod?** If so, use `direct`. The claim path depends on a projected service-account token verified by TokenReview, whereas the direct path uses a per-sandbox nonce, kept in a Secret only the fetch container reads and accepted only from the sandbox's own Running pod's address. The GKE add-on needs `direct`: it serves SandboxClaims, yet its admission policy bans all kubelet-issued credentials in a sandbox pod.

**Which `agents.x-k8s.io` version applies?** With `-api-version` at its default `v1beta1`, the mode defaults to `sandbox_claim`. Under `v1alpha1`, `sandbox_claim` is refused and `direct` is the default.

**Should the cluster report its version?** `-api-version auto` asks the cluster at start, and it needs `-claim-mode` to be set.

Each path then has its own settings.

| Path | Flag | Default | Purpose |
|---|---|---|---|
| claim | `-warm-pool` | `cma-sandbox` | SandboxWarmPool that claims check out from |
| claim | `-token-audience` | `cma-dispatcher` | audience of the pods' projected tokens |
| direct | `-sandbox-template` | `cma-sandbox` | SandboxTemplate that Sandboxes are built from |
| direct | `-workspace-claim-size` | `10Gi` | size of each session's `/workspace` claim |
| direct | `-workspace-storage-class` | empty (cluster default) | StorageClass of that claim |

A `-workspace-claim-size` of `0` backs `/workspace` with an emptyDir, which a suspend discards.

The sandbox pods' ServiceAccount is set by `-sandbox-service-account`. It defaults to `cma-sandbox`, and the value `default` is refused. The sandboxes' namespace comes from the service-account mount unless `-namespace` is given.